# Decision guide: what to return for a tab management call

The Claude API's browser use tool (`browser_toolset_20260801`) has four tab members: `new_tab`, `switch_tab`, `close_tab`, and `list_tabs`. Your application executes them and must pick a result shape. The `browser_state` block mentioned below is the content block that reports open tabs.

**Is the `tab_id` argument valid?** For `switch_tab` and `close_tab`, the API renders the argument into result text. It therefore has to be non-empty, at most 4,096 characters, and free of control characters and Unicode line or paragraph separators. If it breaks those rules, return an error result.

**Did the call fail?** Send ordinary error text with `is_error: true`. A `browser_state` block never accompanies an error.

**Did it succeed?** Make `content` exactly one `browser_state` block, without text or an image. List every tab that is open after the call rather than only the change. When any tabs are open, mark exactly one `"active": true`. When none are, send an empty `tabs`.

The API then writes the text for Claude:

| Member | Text | Values come from |
| --- | --- | --- |
| `switch_tab` | `Switched to tab {tab_id}` | `input.tab_id` |
| `close_tab` | `Closed tab {tab_id}` | `input.tab_id` |
| `new_tab` | `Created new tab with tab_id: {tab_id}, URL: {url}. It is now the current tab.` | The active entry |
| `list_tabs` | `Available tabs:` and one line per tab, or `No tabs available` | `tabs` |

In `list_tabs` output, only the active tab's line ends with `(current)`.

**Is it a different tool?** Results for tools outside the browser toolset never carry the block. For other browser members it is optional, limited to one per `tool_result`, and omitted when you have no tab state to report.